The `--since` flag of `analyze-sessions.mjs`, the analyzer in Anthropic's session-report skill for Claude Code, sets the time window of the usage report. The skill's default is the last 7 days, written `--since 7d`. When the user passes another range, such as `24h`, `30d` or `all`, the skill tells Claude to honor it. An all-time report is produced by omitting `--since` from the default command:

```sh
node <skill-dir>/analyze-sessions.mjs --json --since 7d > /tmp/session-report.json
```